The desk assistant's own opinion that an estimate looks wrong earns no fraud points in the desk_agent eval (anthropics/claude-cookbooks). Points need either a statement from the appraiser in the file notes or the removal of at least two estimate lines by the area check in 9.4 item 1, which strips catalogue lines whose area the appraiser did not confirm. Those are the conditions that step 9.9 of the fictional Acme Insurance manual places on the indicator "Damage inconsistent with described facts".